Actively, the Claude marketplace plugin that gives access to Actively AI's per-account agents, provides 13 tools:

- `generate_smart_fields`
- `get_agent_decisions`
- `get_agent_decisions_sections`
- `get_agent_memory`
- `get_agent_memory_sections`
- `get_bulk_agent_decisions`
- `get_bulk_agent_memory`
- `get_recent_account_activity`
- `get_smart_field_schemas`
- `get_workflow_instructions`
- `list_workflows`
- `lookup_accounts`
- `search_agent_memory`

Nine of the names begin with `get_`, and the remaining four begin with `generate_`, `list_`, `lookup_` and `search_`.